Once Claude has given its final recipe suggestion, a meal-kit company's C# chatbot tries to tack on one more request for a wine pairing. The code pushes the extra message from inside the loop, yet the loop ends and no pairing arrives.

The chatbot uses the Claude C# SDK's tool runner (beta), which repeats requests while Claude calls tools. Each response carries a stop reason that says why Claude stopped generating. The C# runner continues only after `tool_use`, `pause_turn`, or `compaction`. After any other stop reason it exits, even if `SetParams()` or `PushMessages()` changed its state during that turn.

State changes belong on `tool_use` turns only, so a guard goes at the top of the loop body:

```csharp
await foreach (var message in runner)
{
    if (message.StopReason != "tool_use")
    {
        continue;
    }
    // Push the assistant message, a tool result, and any follow-up here.
}
```